Sending instructions to the agent already works in a bike-rental operations service. Now its Go developer is scrolling through autocomplete for a second method that answers yes or no to a paused step.

The method already in use does both jobs. `client.Beta.Sessions.Events.Send` in the Anthropic Go SDK delivers user messages and tool confirmations to a Claude Managed Agents session. Its `Events` field is a slice of `anthropic.BetaManagedAgentsEventParamsUnion`, and the field set on each element determines the kind: `OfUserMessage` for a message, `OfUserToolConfirmation` for an allow or deny decision. One helper can therefore serve both callers:

```go
send := func(ev anthropic.BetaManagedAgentsEventParamsUnion) error {
    _, err := client.Beta.Sessions.Events.Send(ctx, session.ID, anthropic.BetaSessionEventSendParams{
        Events: []anthropic.BetaManagedAgentsEventParamsUnion{ev},
    })
    return err
}
```

The session's stream should be opened before the message goes out, since it delivers only events that occur after it opens.